An engineer proving a bound for a scheduling algorithm wants to limit how many questions go out to parallel workers in each round, especially in the later rounds where higher-effort workers are used.

Two settings of `/math-proof:siege`, a skill in the math-proof plugin for Claude Code, control this. Each round a judge writes self-contained questions, called queries, and each goes to a fresh worker. WAVE, default 4, is the maximum number of queries per round in rounds before ESC_ROUND, the escalation round, whose own default is 4. WAVE_DEEP, default 10, is the maximum per round from ESC_ROUND on. Both are upper limits, so a round may hold fewer. To hold the later rounds to six queries, the engineer writes:

```
/math-proof:siege WAVE_DEEP=6 <problem statement>
```